**An `AnthropicError` from user profiles in the TypeScript AWS package**

Code that uses Anthropic's TypeScript AWS SDK package can hit an `AnthropicError` just by reading one property on `userProfiles` or on `beta.userProfiles`. The reason is that the AWS gateway doesn't serve that feature. The package in the `anthropic-sdk-typescript` repository started throwing this error in version 0.9.0 on 2026-10-20. The property that causes it, on either the beta or the non-beta path, is `actionURLs`.